The Crustdata plugin for Claude has a group of tools for enriching and identifying people. Enrichment here means adding data to a person's record, such as work emails, phone numbers, work history and education. Among the tools shown on the plugin's Claude marketplace listing, the following belong to this group:

- `crustdata_people_enrich_v2`
- `crustdata_people_contact_enrich`
- `crustdata_batch_person_contact_enrich`
- `crustdata_person_identify`
- `crustdata_github_enrich`